If an agent needs status notes between tool calls from Claude Opus 5.6, Claude Sonnet 5.6, Claude Fable 5.2 or Claude Mythos 5.2, check which Bedrock platform it uses. Those four are listed for progress updates on Amazon Bedrock (bedrock-runtime) but are missing from the Amazon Bedrock list. Amazon Bedrock offers the Messages API beta on only Claude Sonnet 5.5, Claude Opus 5.5, Claude Fable 5, Claude Mythos 5.1 and Claude Fable 5.1.